`null` is accepted in only six places in the body of the Claude API's Update a Telemetry Destination endpoint, which changes an organization's OpenTelemetry export target: `display_name`, `traces`, `traces.endpoint_url`, `traces.content_mode`, `traces.max_content_bytes`, and the value of an individual entry inside `headers`. The `headers`, `state` and `workspaces` fields can't be `null` themselves. This body uses `null` in two permitted positions (the header name is an example):

```json
{"display_name": null, "headers": {"x-old-token": null}}
```